**Which skill wins when a project and a user both define it**

A developer may keep a skill in the home directory for use across all projects, while a repository ships its own skill under an identical `name`. An agent with Agent Skills support uses the repository's version in that case, and the user's copy is shadowed. Every existing implementation follows this ordering of project scope above user scope. It is the conventional form of the deterministic precedence rule that an Agent Skills client should apply whenever discovery turns up duplicate names.